Reviewing a pull request that shortens long sessions in a database-migration agent, a tech lead wants a checklist. The agent uses `claude-opus-5-6`, returns its thinking blocks, and retains the latest turns after each summary.

The feature is compaction with preserved thinking on the Claude API (beta, `compact-2026-09-04`). Models with preserved thinking check old thinking against the conversation it came from. Thinking in kept turns, those following the compaction block, remains valid only while all three of these hold:

- Every compaction request since the thinking was produced ran on a model with preserved thinking.
- The kept turns come directly after the summarized messages and are sent unchanged.
- `system` and `tools` match across the requests that produced the thinking, the compaction request and the requests afterward.

The third item has one exception: a tool marked `defer_loading: true` that nothing has referenced.